A freelance developer is setting up a Zoom app that will read and edit room templates, and he would like to know which permissions to request. He has the endpoint tables from the Zoom plugin's Conference Room Connector (CRC) reference in Anthropic's knowledge-work-plugins repository, but those tables list only method, endpoint, summary and operation ID. The reference explains that scope names, the named permissions, are defined per operation in this API and frequently use granular scope names. Its advice is to check the Zoom API Hub operation page for the exact scopes before implementation. In practice he looks up each operation he plans to call, such as `GetaRoomTemplate` and `UpdateaRoomTemplate`, and reads the scopes from each one's own API Hub page.